Every Monday, a litigation counsel at a hotel group writes to a dozen law firms asking where each case stands, and the emails take up his morning. The `litigation-legal` plugin in Anthropic's anthropics/claude-for-legal repository has a command for this chore:

```
/litigation-legal:oc-status
```

It drafts weekly status-request emails to outside counsel (OC) across the whole portfolio. Where the drafts appear depends on his setup. If a Gmail MCP (Model Context Protocol) server is available and authenticated, the command creates Gmail drafts. Otherwise it falls back to markdown drafts saved at:

```
oc-status/[YYYY-MM-DD]/[slug].md
```

Here `[YYYY-MM-DD]` is a date and `[slug]` is a matter's short name, and those files are for manual sending. The Gmail server is not bundled with the plugin, so it has to be configured in his environment.